**Glossary: the parts of an inherited Claude app eval**

Before building an eval for an application that calls Claude, check which of these parts already exist. Reuse those, build only what is missing, and state which parts are reused and which are new before writing any code.

**Test cases.** The example inputs that the app is run against. They need not be formal: a spreadsheet that someone maintains by hand qualifies.

**Grader.** The scoring function that judges each output. An existing grader gets a wrapper around it and is not rewritten.

**Harness.** The script that runs the app over the inputs. A working harness stays in place and is not swapped for a new scaffold.

**Adapter.** A thin layer added to an existing harness so that it emits `results.jsonl` and `traces/`. In the `/claude-api build-eval` workflow, that output shape, specified in `report/SCHEMA.md`, is the only contract that the eval report needs.

**Expected (gold) output.** The answer recorded as correct for a case. Its origin has to be known: a person wrote it, a person verified it, or a model generated it, in which case the specific model matters.

**Reference-match scoring.** Grading by how well an output matches the gold. If one of the models being compared produced the gold, the score rewards imitation of that model.

**Incumbent.** The model that the app uses before a migration. Gold taken from the incumbent is the case where the imitation problem applies most.

**Rubric, pairwise judge.** A rubric grades an output against stated criteria, and a pairwise judge compares two outputs with each other. Either is preferred over reference matching when the gold came from a compared model. The other remedy is to have a human verify a sample of the gold first.